# Same provider, two installs: Microsoft Foundry on Docker Compose and on Kubernetes

Suppose a team tests self-hosted Claude Managed Agents on Docker Compose and runs production on Kubernetes, with Microsoft Foundry answering model calls in both. The provider block in the settings file can be identical:

```yaml
inference:
  provider: foundry
  foundry:
    resource: my-resource
```

Here `resource` is the Foundry resource's name, which is the leading part of its hostname, so this block refers to `my-resource.services.ai.azure.com`. The credential is absent from the block because it comes from the server's environment, as either a Foundry API key or Microsoft Entra ID. How it arrives depends on the install.

**Compose.** To use a key, set `ANTHROPIC_FOUNDRY_API_KEY` and pass the variable to the server. If doing so changed `.env` or `docker-compose.yml`, apply it with `docker compose up -d`, because restarting leaves those two files unread.

**Kubernetes with a key.** Store `ANTHROPIC_FOUNDRY_API_KEY` in the `cma-server-upstream` Secret. An install whose server values file contains `earlierNames: true` uses another name for that Secret.

**Kubernetes with Entra ID.** Leave the key unset. The server chart hands over no AWS, Google Cloud, or Azure variables, so cloud credentials come through workload identity. Create a service account with the cloud's workload identity annotation, which the chart's `values.yaml` names, and point `server.serviceAccountName` at it. Azure Kubernetes Service additionally requires `server.azureWorkloadIdentity` set to `true`.

Both installs follow the same order: change the settings, supply the credential, restart the servers (or run the Compose command above), and check the provider.